**Q: When the bug agents in `/code-review` report something, does anything double-check it before I see it?**

Yes. In the code-review plugin from anthropics/claude-plugins-official, `/code-review` launches parallel subagents to validate each issue found by agents 3 and 4, its two bug agents. A validator receives the PR title and description plus a description of the issue, and must confirm with high confidence that the issue is real. If "variable is not defined" was flagged, for example, the subagent checks that this is actually true in the code. For a violation of a CLAUDE.md guideline file, it checks that the rule is scoped for that file and is actually violated. Opus subagents handle bugs and logic issues, and sonnet agents handle CLAUDE.md violations. Issues that aren't validated are filtered out.